**Blocking scripts in remote HTML previews while keeping web browsing**

An administrator may want HTML files from SSH and WSL sessions to preview without executing scripts in Claude Desktop's Code tab, yet leave users free to visit external sites. The managed setting for that is `disableRemotePreviewScripts`, given the value `true`:

```json
{ "disableRemotePreviewScripts": true }
```

Each pane has its own minimum version: v7.37095.0 for the **Files** pane and v5.1231.0 for the Browser pane. An exported copy opened in a regular browser executes its scripts whether or not the setting is present.